A tool sent to Claude with `strict: true` leaves one thing behind: its JSON schema, held in a cache for up to 24 hours since last use. The reason is that strict tool use shares a grammar pipeline with the rest of structured outputs, so both follow one retention rule. The prompt isn't stored, and neither is what Claude returns. That cached schema, along with restrictions that apply to Covered Models, is noted in the feature's eligibility for zero data retention (ZDR), which is listed as qualified.